Delegation, Description, Discernment, and Diligence are four competencies that teachers practice for working with AI in a Claude Academy course. Because every one of the four names starts with D, the course calls them the four Ds, or 4Ds. Used together on a single task, they make up the 4D workflow taught in AI Fluency for K-12 Educators.